Choosing a different definition of adverse event or serious adverse event in a protocol does not change what must be reported when the study is performed under an Investigational New Drug (IND) application. As the NIH/FDA clinical protocol template in the clinical-trial-protocol skill of Anthropic's anthropics/healthcare repository points out, a protocol might adopt, say, the ICH GCP definition of an adverse event, yet FDA regulations still require IND reporting to follow the definitions in 21 CFR 312.32(a).